**Q: How do I get the Building blocks code-along from Anthropic's `cwc-workshops` repository running on my machine?**

You need Python 3.10 or newer. The setup is done once: clone the repository, move into the `building-blocks` folder, create and activate a virtual environment, install the requirements, export your API key and run the check script.

```bash
git clone https://github.com/anthropics/cwc-workshops
cd cwc-workshops/building-blocks
python3 -m venv .venv && source .venv/bin/activate
pip install -r requirements.txt
export ANTHROPIC_API_KEY=<your workshop key>
python check.py
```

If everything is in order, `check.py` should print three lines starting with `ok`. When something is wrong, the script tells you what to do. After that you can run any of the six programs, since each step stands alone.